Seven JSON Schema types are accepted by Claude structured outputs, the API feature that holds responses or tool inputs to a schema: object, array, string, integer, number, boolean and null. The numerical constraints `minimum`, `maximum` and `multipleOf` are not supported, and neither are complex array constraints. A quantity field is therefore declared by its type alone:

```json
{"type": "integer"}
```

With Pydantic models in Python or Zod schemas in TypeScript, the SDK removes unsupported constraints and validates them client-side. A raw schema in `output_config` is sent as written.